**Licenses for the tools behind the Nextflow skill: all the same, or different?**

They differ. The nextflow-development skill in the bio-research plugin of Anthropic's knowledge-work-plugins repository lists three pieces of software it relies on, each under its own terms. The nf-core pipelines are under the MIT License. Nextflow itself is under the Apache License, Version 2.0. The NCBI SRA Toolkit is in the public domain. The skill points to a page for each: https://nf-co.re/about for nf-core, https://www.nextflow.io/about-us.html for Nextflow, and https://github.com/ncbi/sra-tools/blob/master/LICENSE for the SRA Toolkit.